**A `groups_jsonpath` expression that filters on one entry**

In the Claude apps gateway's `gateway.yaml`, this `groups_jsonpath` value selects the token entry whose `resource_id` is `<id>` and reads its role names as groups:

```yaml
oidc:
  groups_jsonpath: $.user_authorization[?@.resource_id=='<id>'].permissions[*].name
```

Replace the field names and `<id>` with the ones your identity provider (IdP) uses. Filter on an ID that the IdP assigns rather than on a display name, so that roles belonging to other applications don't count as groups. The key requires v2.1.331 or later on each gateway replica.